**Q: Once I've described a new jurisdiction's filing rules to the entity-compliance skill, I shouldn't have to repeat them for our next subsidiary there, right?**

Right. Anthropic's entity-compliance skill, in the claude-for-legal corporate-legal plugin, stores your answers in the `custom_jurisdictions` block of `compliance-tracker.yaml`:

```yaml
custom_jurisdictions:
  - jurisdiction: "[State / Country]"
    jurisdiction_type: "[US state / Canada province / EU member state / other]"
    filings:
      - type: "[filing type]"
        due_basis: "[fixed: MM-DD / anniversary month / other description]"
        typical_fee: "[amount or unknown]"
        notes: "[any other relevant information — e.g., local agent required, filing in local language]"
    added_by: "manual"
    added_date: "[date]"
```

That custom definition applies to all entities in the jurisdiction, not only the one you were discussing. Future `--init` runs and later entity additions pick it up automatically. The `added_by: "manual"` and `added_date` fields show that the definition was entered by hand and when.